A bike rental company is expanding from Lisbon to Berlin and Seoul. Its plan calls for three separate support bots, one per language, each with its own code to maintain.

With Claude, one customer support chatbot can serve customers in many languages. Multilingual support is available on every Claude model and always on in the Messages API. If riders pick their language in the app, the developer interpolates that choice into the system prompt instead of relying on Claude to infer it from the message. In Python with Claude Opus 5.6:

```python
client = anthropic.Anthropic()
language = "Korean"  # the rider's choice in the app

message = client.messages.create(
    model="claude-opus-5-6",
    max_tokens=1024,
    system=f"Always respond in {language}, regardless of the language the user writes in.",
    messages=[{"role": "user", "content": "How do I reset my password?"}],
)

print(message.content)
```

Anthropic's Customer support agent guide covers building the chatbot itself.